**Q: I'm reviewing a pull request on anthropics/terraform-provider-anthropic that fits one of the permitted exceptions, and all its conditions hold. What do I actually post?**

Post a note that does not block, and file no finding for the change itself. REVIEW.md allows two cases: an error moved from apply to plan, and a break that comes with a state migration. For either one, the note says three things: which case it is, what the pull request shows for each of that case's conditions, and which findings from CI's `breaking-changes` job the case accounts for. The job knows nothing of the allowed cases and has no allowlist, so it is often red on them. Reviewers match each of its findings to the declared change by resource type and path, and report any left over.